**Claude made me an Excel workbook, but in the chat it looks like a plain table with no colors or formulas. Did it ignore my formatting instructions?**

You can't tell from the preview alone. When Claude creates an Excel spreadsheet, the chat preview shows basic table structure. The actual file contains working formulas, formatting, color-coded cells, and typography that may not appear in chat.

Download the spreadsheet and open it to see the full sheet with all of its formatting intact. Do that before you request changes, since the elements that seem to be missing in the preview may already be in the file.